# Worked example: testing a countdown in a Claude Code mod

A Claude Code mod named `countdown` handles `/countdown`, which takes a number of seconds and shows a toast at zero. This JavaScript file holds only the hook under test and doesn't register the command:

```javascript
export function register(on) {
  on('command.run', { command: 'countdown' }, async ($, e) => {
    let left = Number(e.args)
    const timer = $.clock.every(1000, () => {
      left -= 1
      if (left === 0) {
        timer.cancel()
        $.ui.toast('Time is up')
      }
    })
    return {}
  })
}
```

`e.args` holds the text typed after the command. `$.clock.every(1000, ...)` starts a one-second repeating timer, `timer.cancel()` stops it, and the empty return object prints nothing in the transcript.

The TypeScript test covers three seconds of behavior without waiting for them:

```typescript
import { expect, mock, test } from 'claude-code/testing'

test('the countdown ends with a toast', async ($, on) => {
  const clock = mock.clock(on)
  const toasts: string[] = []
  on('ui.toast', ($, e) => {
    toasts.push(e.text)
    return { value: undefined }
  })

  await $.command.run({ command: 'countdown', args: '3' })
  await clock.advance(2000)
  expect(toasts).toEqual([])
  await clock.advance(1000)
  expect(toasts).toEqual(['Time is up'])
})
```

`mock.clock(on)` answers every `$.clock` call from a clock that begins at `0` and stands still until the test moves it. The `ui.toast` stub answers in Claude Code's place and records each toast's text.

After `advance(2000)` the timer has fired twice, and the empty array proves the toast isn't early. One more second brings the count to zero, and the single entry proves it appears once. Checking on the very next line is safe because each `advance` resolves only after the timers that came due have run.